Next-prompt suggestions in Claude Code, the prompts it can propose after Claude responds, are each generated by a short background request. That request goes to the same model your session is using, and it counts toward your plan's usage limits or your API costs. Because it reuses the conversation's prompt cache, the request is mostly cache reads plus a few output tokens. Claude Code skips a suggestion when the prompt cache is cold, to avoid unnecessary cost.